**Q: Am I right that vendor-ai-review goes beyond data handling and also covers model updates, who owns the outputs and who pays when they're wrong?**

Yes. The vendor-ai-review skill in Anthropic's claude-for-legal repository (ai-governance-legal plugin) lists each of those as its own term.

Under model changes, it looks for any obligation to give notice of material changes to the model, and for whether version pinning is available.

Output ownership / IP covers who owns AI-generated content, whether the vendor takes any license-back on outputs, and whether there is any IP indemnity.

Liability for outputs asks whether the vendor accepts any liability if the AI produces harmful, incorrect or infringing outputs, and it examines the cap structure and carve-outs.